For Claude single sign-on, PingOne needs Claude's ACS URL and Entity ID, and the Claude side needs PingOne's IdP metadata. The two service provider values come from the WorkOS setup flow and go into PingOne through the "Manually Enter" option. The metadata is downloaded from PingOne and uploaded when the WorkOS flow asks for it. This exchange is part of the SAML configuration step of PingOne setup for Claude.